# Changing cloud settings on a bucket that Anthropic writes to

An edit to IAM roles or bucket settings can break customer-owned storage without an immediate alert. If your Claude API organization relies on the organization webhook events (beta) `external_storage.failed` and `external_storage.recovered`, plan the verification around how each kind of breakage shows up.

**Allow for delay.** Anthropic checks the bucket once a day, so a failure event can trail your change by a day or more. It usually arrives about 15 minutes after the failing check, and later checks don't resend it while the bucket keeps failing. A quiet afternoon after a deployment proves little.

**Adding a setting.** A new lifecycle rule is one example of a change that fails the check even though writes continue. Objects still arriving doesn't mean that the bucket will pass.

**Removing or changing an IAM role.** Two quiet outcomes are possible:

- The check reaches no result. `status.last_checked_at` stops moving, `status.healthy` holds its earlier value, and both events might be missed until a check reaches a result. Inspect the roles that give Anthropic access.
- Only the roles for Transcripts and Safety Cases fail. The check can still pass, both events might be missed, and `status.healthy` might not change. Look for those objects in the bucket yourself.

**Breaking and reverting within a day.** Writes that fail and work again between two checks might trigger neither event, and `status.healthy` stays unchanged.

Because of these gaps, keep two other signals running through any change: watch for objects arriving in the bucket while you send requests, and catch up on missed events at a regular interval.